Screenshot settings for the Claude API computer use tool cover resolution, encoding and metadata. General desktop tasks call for 1024x768 or 1280x720, and web applications call for 1280x800 or 1366x768. Going above 1920x1080 is best avoided, as it can cause performance issues, and any higher resolution requires accurately scaled coordinates. Images are encoded as base64 PNG or JPEG, with compression worth considering for large ones. Relevant metadata, such as a timestamp or the display state, should be included.